**Someone told me beta features like context editing can't be used under ZDR. True?**

Not for this feature. Context editing on Claude Platform is in beta, enabled with the `context-management-2025-06-27` header, and it is eligible for zero data retention (ZDR). There is one caveat: restrictions apply to Covered Models, so check those restrictions for the model you use. The context edits themselves, both tool use clearing (`clear_tool_uses_20250919`) and thinking clearing (`clear_thinking_20251015`), are applied in real time.